`user_profile_id` is a parameter of `client.messages.create` in the Claude API TypeScript SDK. Its value is the id of a user profile, as returned by the user profiles API, for example by a call to `client.userProfiles.create(...)`. User profiles are a non-beta feature. In the request below, `profileId` is a variable holding that returned id.

```typescript
const response = await client.messages.create({
  model: "claude-opus-5-6",
  max_tokens: 16000,
  user_profile_id: profileId,
  messages: [{ role: "user", content: "What is the capital of France?" }],
});
```